**What ends by itself and what you end: questions about Claude Code 2.1.307**

Claude Code 2.1.307, released October 21, 2026, included four changes about things coming to a stop.

*How long can a checkout hook run on a self-hosted runner?*
Thirty minutes by default. The release changed the runner to stop a checkout hook at that point, and the session's setup fails as a result. An operator whose hook is slower has two options: a higher value for `--checkout-hook-timeout-min`, or the value `0`.

*When does voice dictation in the VS Code extension switch itself off?*
It stops at the 2-minute limit, or after 15 seconds in which no speech is recognized. The release added a notice on the microphone button that explains which happened and confirms that the text so far is kept.

*How long does a leftover Claude process last after a VS Code extension restart?*
It usually ends on its own within about 10 minutes. The release extended the extension's "still open somewhere else" notice to include this kind of process.

*How do I end an ongoing Code Review subscription on a pull request?*
The command `@claude review always` creates such a subscription, and the release added a command to end it:

```
@claude review stop
```

The forms `@claude review off` and `@claude review pause` do the same thing. None of the three starts a new review.